**Reviewing a pull request that pairs `region="us-east5"` with `claude-opus-5-5` on Google's managed Claude. Anything I should flag?**

Flag the pairing. A value like `"us-east5"` or `"europe-west1"` selects a regional endpoint on Claude Models on Google Cloud (Google managed), and regional endpoints serve only Claude Sonnet 4.6 and earlier models. Claude Opus 5.5 needs a global or multi-region endpoint.

Ask the author why a single region was chosen. Regional endpoints, hosted at `{region}-aiplatform.googleapis.com`, send requests only to the named region and are meant for single-region data residency or strict compliance mandates. On Claude 4.5 and later models they also cost 10 percent more than global, a premium that reflects infrastructure costs for dedicated regional capacity.